Who starts a Claude Managed Agents session when the agent is defined in Terraform? The application does, or a deployment does when its schedule comes due. Creating sessions is outside what the Anthropic Terraform provider (beta) does, so the configuration's part is to publish the IDs that a session needs. Point an output at each resource's `id`:

```hcl
output "environment_id" {
  value = anthropic_beta_environment.dev.id
}

output "agent_id" {
  value = anthropic_beta_agent.assistant.id
}
```